**A stream drops during Claude's thinking**

When a streamed Claude API response times out during the thinking phase, in which Claude reasons before answering, look at how your own side counts time. A timer that restarts on every event lets the stream carry on as events keep coming, so make each event count as activity. If that isn't how you want to handle it, allow more time overall. The setting to change in either case is your client's or proxy's timeout.